**Info tab (`i`) of the MCP Inspector TUI**

The Info tab in the MCP Inspector's terminal interface shows the server configuration, with credential headers and URL query tokens masked. It also lists the server's name, version and instructions, and the roots the client advertises, which `e` lets you edit. For a connected HTTP or SSE server the tab adds the Server Card: its source, the trust of each `extensionsInfo` entry, and every difference from the live connection.